Zeros in top-level `usage.input_tokens` and `usage.output_tokens` do not mean that a summary took no tokens. In an example on-demand compaction response from `claude-opus-5-6` on the Claude API (beta), both of those fields read 0, yet the summarization consumed 144 input tokens and produced 276 output tokens. Those two counts are reported in an entry with `"type": "compaction"` inside the `usage.iterations` array.